A developer has just moved a code-review bot away from a stored API key. The bot still gets answers from Claude, yet the **Authentication events** tab in the Claude Console shows nothing from it, so there is no sign that the new login path is in use.

The new path is Workload Identity Federation, where the SDK exchanges a JWT-SVID (a short-lived identity token from Idira Secure Workload Access) for an Anthropic access token. Exchanges appear on that tab. A reply with no exchange means the SDK authenticated with another credential.

Remove the two credential variables from the bot's environment and run it again:

```bash
unset ANTHROPIC_API_KEY ANTHROPIC_AUTH_TOKEN
```

The setup works once Claude replies and the tab shows a successful exchange.